`aws-external-anthropic:CallWithBearerToken` is the IAM action to grant to principals that should be allowed to use API key authentication on Claude Platform on AWS. It comes in addition to the usual permissions. An API key principal needs everything that a principal signing requests with SigV4 needs, and that includes both STS actions, `sts:GetWebIdentityToken` and `sts:TagGetWebIdentityToken`.